Someone about to pay for a broad latency comparison on a Claude API workload needs to know the runs, their sequence, the duration, a price range and the final outcome. They should also see which changes will be tested: all that suit the shape of the workload, plus those they asked for and newer ones. Every excluded change needs a stated reason. About a screenful holding these items makes up the plan of a measured latency search.